**Q: What does "Beta" mean for an MCP extension? Should I hold off until it's finished?**

You're invited to try it. In SEP-3392 (Extension Lifecycle, created 2026-09-25), Beta marks a Model Context Protocol extension that the Core Maintainers are willing to have implementers use. Real usage is the purpose of the stage: implementers discover what needs to change, and the design iterates in response. That means the design is not fixed, and breaking changes are allowed, though they're documented and expected to be rare. A Beta extension leaves the stage in one of three ways. It advances to Stable, as a maintained extension outside the core specification; it is promoted to Core; or it is archived.